An engineer at a software services firm spends his days writing applications that call Claude and let it use tools. His manager has asked him to get certified, and he needs to choose the exam that matches hands-on building rather than system design or everyday use. The right one is Claude Certified Developer: Foundations, the credential in Anthropic's Claude Certification Program for engineers building applications with Claude. It includes training on three areas: the Claude API, tool use and agent development. Anthropic announced it as a new certification on July 23, 2026. Each credential in the program is matched to role-specific skills, so a client who sees this one knows that the holder was tested as someone who builds with Claude.